Rare biopsies gave a clinician-scientist only about 6,000 cells across a few patients, and he asks how to correct the differences between patients with so little data. For small datasets of fewer than 10k cells, the scvi-tools skill in Anthropic's bio-research plugin suggests a simpler, more regularized scVI, the unsupervised model for batch correction. Its scRNA-seq integration reference sets `n_latent=10` for a smaller latent space, `n_layers=1` for a simpler model, and `dropout_rate=0.2` for more regularization. Training then uses `max_epochs=400` and `batch_size=64`.

```python
model = scvi.model.SCVI(
    adata,
    n_latent=10,         # Smaller latent space
    n_layers=1,          # Simpler model
    dropout_rate=0.2     # More regularization
)

model.train(
    max_epochs=400,
    batch_size=64
)
```

The first three settings belong to the model's constructor, and the last two go to `model.train`.